**Q: If a number from the workbook ends up quoted in a deck or a memo, does the xlsx-author skill ask for anything special?**

It asks for a named range, which is a cell or group of cells given a name in the workbook. The xlsx-author skill, which belongs to the earnings-reviewer plugin in Anthropic's financial-services GitHub repository, calls for named ranges for any value referenced from a deck or memo. The trigger is that outside reference: once a deck or memo draws on a value in the workbook, that value should have a name. This is one of the skill's workbook conventions, which mirror the `audit-xls` skill and apply when Claude produces a `.xlsx` file in a headless managed-agent session.